**Why Claude keeps speaking the same language after a display change**

Switching the Claude app's display language has no effect on a spoken language that was already selected, so Claude goes on talking as before. Before any selection is made, spoken conversations may begin in whatever language the device uses. One way to change course mid-conversation is to ask Claude aloud to switch. These rules govern the voice language in Claude's voice mode, where non-English languages are in beta.